Hana inherited a mobile app along with a sprawling file of notes for Claude. Before adding anything of her own, she wants to know which kinds of entry should never have gone in.

Four kinds are listed in the update guidelines of the claude-md-improver skill, part of Anthropic's CLAUDE.md Management plugin, as content not to add to a CLAUDE.md file:

- Obvious code information, such as restating what a class name already says.
- Generic best practices, which are universal advice and not project-specific.
- One-off fixes, which won't recur and clutter the file.
- Verbose explanations, where a concise line would serve.

The guidelines' core principle explains the strictness: the context window is precious, and every line must earn its place. Hana can hold each existing entry, and each of her own drafts, against these four categories.